# Mock Interview: Four Questions on Claude and .NET

This practice round checks a candidate's knowledge of Anthropic's official C# SDK.

**Interviewer:** Our codebase already uses Microsoft.Extensions.AI. Can Claude fit into it?

**Candidate:** Yes. The C# SDK integrates with the `IChatClient` interface from Microsoft.Extensions.AI, and function invocation is supported as part of that integration.

**Interviewer:** Suppose we work with the Messages API directly and want tools. What do we get?

**Candidate:** Tool use is supported through the Messages API. If we want the tool execution loop to run automatically, there is `BetaToolRunner` in `Anthropic.Helpers.Beta`, next to the other beta helper utilities. I would point out to the team that the runner is beta, and that the SDK's Managed Agents support is beta too.

**Interviewer:** Where are the tool types themselves?

**Candidate:** That depends on the endpoint. On the non-beta side, `Anthropic.Models.Messages` has the tool definition classes, whose names follow the `Tool*` pattern, plus `ToolUseBlock` and `ToolResultBlockParam`. The beta endpoint has its own set, named `BetaTool*`, in `Anthropic.Models.Beta.Messages`.

**Interviewer:** Last one. We may reach Claude through a platform client. What would you install?

**Candidate:** The platform clients ship as separate NuGet packages, so I would add the one we need. There are four namespaces. `Anthropic.Vertex` provides `AnthropicVertexClient`, `Anthropic.Foundry` provides `AnthropicFoundryClient`, and `Anthropic.Aws` provides `AnthropicAwsClient`. The fourth breaks the naming pattern: the class in `Anthropic.Bedrock` is `AnthropicBedrockMantleClient`.

**Assessor's remarks.** Full marks require the beta label on both `BetaToolRunner` and Managed Agents, both namespaces for tool types, and the word `Mantle` in the Bedrock class name.